Run, sample, status and cancel are the four words that follow the `batch_` prefix in a group of tools on a Claude marketplace listing. Written in full and in alphabetical order, the identifiers are `batch_cancel`, `batch_run`, `batch_sample` and `batch_status`. This batch group belongs to Botify MCP, a plugin tagged "AI search visibility, from insight to action".